# Worked example: one founder, three questions for SuperMe

Suppose a founder has added SuperMe, a plugin from the Claude marketplace, and asks three questions in one week. SuperMe's listing describes when each of its included skills should be used, so each question can be matched to a skill.

**Monday: "nobody replies to my cold emails".** This wording is one of the listing's examples for `get-customers`, the skill meant for users who ask how to get customers, launch or grow. Had the founder written "how do I get my first 10 customers" or "which channel should we test first", the same skill would have fit.

**Wednesday: "is 40% retention good for B2B".** Here the founder has a number and wants to know what it is worth. The `evaluate-metrics` skill is meant for questions about whether a number or test result is good or real. Its other listed examples are "is this A/B result real" and "what retention should we aim for".

**Friday: "should I raise now or wait".** A question about whether, when or how to raise money belongs to `fundraise`. Follow-ups such as "how much should we raise at seed", "SAFE or priced round" and "how do I find angels" are also among that skill's examples.

All three messages are casual, and each skill's description says that a casual question qualifies. As for the response, the listing claims that asking for advice, ideas or feedback yields more than a single, summarized chat response. It says the user sees the actual people who have done the work debating in real time, with constructive pushback, key context and relevant trade-offs.